**Raw HTTP: narrowing the file list to one session**

*No SDK here, just plain requests. How do I restrict the Files API listing to a single Claude Managed Agents session?*

Add the query parameter `?scope_id=<session_id>` to the list request, and send the beta header that this filter requires:

```
anthropic-beta: managed-agents-2026-04-01
```

SDK users have to supply the same header themselves, because `client.beta.files` does not add it. In TypeScript you pass it in the call's `betas` option:

```ts
client.beta.files.list({
  scope_id: session.id,
  betas: ["managed-agents-2026-04-01"],
})
```

The parameter name is `scope_id` in both forms, and its value is the ID that session creation returned. The filtered list covers files the agent wrote to `/mnt/session/outputs/` along with the files you mounted as inputs.